The Revenue Model and Income Statement tabs are two of the six tabs in the Excel model produced by Task 2 (Financial Modeling) of the initiating-coverage skill in Anthropic's financial-services repository. The Revenue Model tab has a product breakdown of 20-30 rows plus a geography breakdown of 15-20 rows. The Income Statement tab is a full P&L (profit and loss statement) with 40-50 line items, covering 3-5 historical years and 5 projected years.